A freelance developer's project has a startup script that installs dependencies. On her laptop the step is wasted time, since everything is already there, but it is needed when Claude Code runs in a remote web environment. She has been commenting the step in and out by hand.

One hook script can tell the two apart. Claude Code hook handlers run with Claude Code's environment, and the `$CLAUDE_CODE_REMOTE` environment variable is `"true"` in remote web environments. In the local CLI it is not set. Her command hook, a shell command that Claude Code runs on an event such as `SessionStart`, can test for it:

```bash
if [ "$CLAUDE_CODE_REMOTE" = "true" ]; then
  ./install-deps.sh
fi
```

The test compares against `"true"`, because locally the variable is absent and a check for `"false"` would never succeed. Cloud sessions don't read her local `~/.claude/settings.json`, so the hook can't live only there.